**Who controls my rate limits when I call Claude via Google Cloud?**

The operator of your offering does. On Claude Models on Google Cloud (Anthropic managed), Anthropic manages the rate limits. On Claude Models on Google Cloud (Google managed), Google Cloud manages them. Using a Google Cloud project does not settle the question, since both offerings use Google Cloud credentials and both appear on your Google Cloud bill. To tell which case you are in, look at where your requests go. The host `claude.googleapis.com` means the Anthropic managed offering and Anthropic-managed limits, while an Agent Platform host such as `aiplatform.googleapis.com` means the Google managed offering and limits managed by Google Cloud.